Regan Marshall, IT Manager at YMCA South Australia, compared two parts of the nonprofit's adoption of Claude. "The technical implementation was straightforward," Marshall noted in the Claude case study. "The bigger investment has been in change management." The reason Marshall gave is that AI requires a fundamentally different way of thinking about how to approach work, and that this shift takes time.